The `compaction` block returned by on-demand compaction, a Claude API beta, holds a readable summary and a `signature`. To continue the conversation, the application replaces the messages it sent with the returned assistant message and keeps the block exactly as the API returned it, signature included. Each later request carries exactly one such block and the `compact-2026-09-04` beta header. The message has this shape, with the summary and signature shortened here for display:

```json
{
  "role": "assistant",
  "content": [
    {
      "type": "compaction",
      "content": "Summary of the conversation: ...",
      "signature": "EuYBCkQY..."
    }
  ]
}
```